**Q: We already have an enforcement playbook and an escalation matrix written up. Will I have to type all of that out again when I set up the ip-legal plugin?**

No. The cold-start-interview skill, which sets up the ip-legal plugin in Anthropic's claude-for-legal repository, tells Claude to assume that this kind of information is already written down somewhere. That covers company descriptions, playbooks, escalation matrices, style guides, handbooks, jurisdiction lists and matter portfolios. For anything longer than a sentence, the default ask is "Paste a link or a doc, or give me the short version." Claude is to prompt for the link or paste before asking you to type from memory. The skill's view is that an interviewer who makes people re-type what they've already written "has failed the first job of an interviewer."